Hana, a data analyst at a logistics firm, is writing her first Python script that asks Claude a question through Amazon Bedrock. She has her question as a plain string and isn't sure how to package it for the request.

The Amazon Bedrock `converse` call takes a list of messages, and each message is a dictionary with two keys. The `role` says who is speaking: "user" for Hana's side, or "assistant" for a reply from Claude. The `content` is a list of blocks, and a text block is a dictionary with a `text` key.

```python
text = "What's 1+1?"
user_message = {
    "role": "user",
    "content": [
        {"text": text}
    ]
}
messages = [user_message]
```

Her string goes inside the block, and the block goes inside the `content` list. A reply from Claude that she adds to the history has the same shape with `"role": "assistant"`.